# Timeline: A 300-Contract Category Under diligence-issue-extraction

This sequence follows the instructions that the diligence-issue-extraction skill, from Anthropic's claude-for-legal corporate-legal plugin, gives Claude for a large category in an M&A virtual data room (VDR), such as 300 contracts.

**Before reading.** If the practice configuration shows Luminance or Kira in use, bulk contract review and high-volume clause extraction go to the ai-tool-handoff skill. The skill is not a substitute for bulk AI review. As the "judgment layer," it holds on to side letters, amendments and whatever the AI tool struggles with.

**During review.** Documents are processed in batches, and the running issues list is updated at the end of each batch.

**When a red finding appears.** Under a red/yellow/green house scheme, red means the deal's value or structure is affected. A change of control needing a major customer's consent is one example, and undisclosed material litigation and an IP ownership gap are the others. Claude is told to flag such a finding at once instead of holding it until the category is complete.

**When a finding is ambiguous.** An item that could be either a closing action or a post-closing covenant goes to the closing-checklist skill with a flag. That skill can remove it if the purchase agreement says otherwise. In the skill's words, "Under-handoff is a one-way door; over-handoff is corrected in review."

**At assembly (Step 5).** Findings are grouped by request list category and ordered by severity. The memo reports N of M documents reviewed, coverage (all, above a dollar threshold, or top N) and counts by severity. A "Bottom line" gives the one thing the deal team needs to know, followed by each finding in house format. A Gaps list names request items with no responsive document and documents referenced but absent from the VDR.